Before writing code that calls a Zoom Tasks endpoint, a developer should look up the exact permissions for that call on its Zoom API Hub operation page. The reason is that each operation carries its own scope names, and these are often granular. This warning comes from `skills/rest-api/references/tasks.md`, the Zoom Tasks API inventory in the partner-built Zoom plugin of the anthropics/knowledge-work-plugins GitHub repository.